A hostname that doesn't exist and an address that isn't publicly routable produce the same failure message on an Anthropic OpenTelemetry destination: `invalid address`. Other failed deliveries are described with messages such as `timeout`, `connection failure`, `temporary DNS failure`, `TLS failure`, `redirect (status 301)` or `HTTP error (status 503)`. The message for the most recent failure is held in the `last_error` attribute, read through the `anthropic_telemetry_destination` data source in Anthropic's Terraform provider.